**Getting a correct object count from Claude**

A count that was off by one was corrected with two additions to the prompt. First, Claude was told that it has perfect vision and great attention to detail, making it an expert at counting objects in images. Second, it was asked to think step by step in `<thinking>` tags and analyze every part of the image before answering in `<answer>` tags. Claude then scanned left to right and reported 9 dogs, where the bare question had produced 10. This is the dog-counting demonstration in the Claude Cookbook's vision best-practices notebook (May 8, 2024), coded for `claude-opus-5-5`.